After her company changed how Claude Code connects, a mobile developer notices that it no longer searches the web when she asks about a recent library release. She reinstalls Claude Code, and nothing changes.

Nothing is broken. Her sessions now go through the Claude apps gateway, a self-hosted service between Claude Code and the model provider, and server-side web search is not available on gateway sessions.

The reason lies in what the client can see. The Claude Code CLI can't tell which upstream provider the gateway routes a request to, so it can't verify that web search is supported there. It therefore disables the WebSearch tool on gateway sessions. Administrators planning a Claude apps gateway rollout should tell developers ahead of time that WebSearch will be off once they sign in through the gateway.